**Starting a runner session in one folder of a repository**

Operators of Claude Code's self-hosted runner can have Claude begin working in a particular folder of a repository without changing how settings and hooks are loaded. Those continue to load as they would if no starting folder were given. Release 2.1.330 introduced two ways to set this: the environment variable `SELF_HOSTED_RUNNER_START_DIR` and the matching flag `--start-dir`.